An IT engineer at a property management company is wrapping a booking API in an MCP server. His tools have to send HTTP requests to that API, and he is about to go looking for another package to install for the job.

He already has one. `httpx2` is an HTTP library that comes with the MCP Python SDK. He can create one client near the top of `server.py` and let all his tools use that connection. With version 2 of the SDK:

```python
import httpx2
from mcp.server import MCPServer

mcp = MCPServer("rooms")

# your tools use this connection to call the booking API
api = httpx2.AsyncClient(base_url="https://booking.example.com")
```

The address shown belongs to a fictional API, so he substitutes his own in `base_url`. Inside an `async` tool such as `book_room`, he sends the booking with `await api.post()`.